**Q: Zoom Contact Center inboxes: which OAuth scopes for create, get, update, delete and list?**

The granular scopes reference in the Zoom plugin for Claude (in the `anthropics/knowledge-work-plugins` repository) lists five scopes, meaning permission strings, for managing inboxes:

| Task | Scope |
|---|---|
| Create an inbox | `contact_center:write:inbox:admin` |
| Get an inbox, or get its email notification list | `contact_center:read:inbox:admin` |
| Update an inbox, or update an inbox email notification | `contact_center:update:inbox:admin` |
| Delete inboxes | `contact_center:delete:inbox:admin` |
| List inboxes | `contact_center:read:list_inboxes:admin` |

Listing has its own resource name, `list_inboxes`, separate from the `inbox` resource used to get a single inbox. Email notifications have no resource of their own in this table and share the `inbox` read and update scopes.